# Forum thread: letting a pipeline manage organization resources

**Question.** Our nightly pipeline should create workspaces on the Claude API through the Anthropic Terraform provider. My plan is to sign in once as admin on the shared runner and leave that credential there. We already have a GitHub Actions issuer. Is this reasonable?

**Accepted answer.** Change the plan. A long-lived organization admin credential on a shared runner is exposed, since provisioners, external data sources and other providers in the configuration can read credentials from the environment. Moving it into the provider block is no better, as that content is copied into plan files.

The admin login is meant for a person at a terminal:

```bash
ant auth login --profile admin --scope org:admin
```

It makes `admin` the active profile, and `ant profile activate default` switches back. It is the way to have Terraform create a pipeline's service account, issuer and rule in a single apply.

For the pipeline itself, use a Workload Identity Federation profile. It can manage organization resources, within the documented permissions and constraints, when two conditions hold. Its federation rule grants `org:admin`, and the rule targets a service account whose `organization_role` is `admin`. An account left at the default, `developer`, doesn't qualify. Create that particular rule in the Claude Console.

**Follow-up.** And the issuer we already have?

**Reply.** Import it into Terraform and don't create a new one. Set `name` to the name it has now. A GitHub Actions issuer uses `issuer_url = "https://token.actions.githubusercontent.com"` and finds its signing keys through OIDC discovery. Once it backs your `org:admin` rule, make further changes to the issuer in the Claude Console.